Extended thinking is the thinking mode of Claude Opus 4.5. It is the manual `budget_tokens` mode found on earlier models. The current lineup has adaptive thinking instead, which lets the model decide how much to think, steered by the effort parameter. Claude Fable 5.2, Claude Opus 5.6 and Claude Sonnet 5.6 have adaptive thinking always on. Claude Haiku 5.5 has adaptive thinking too, but it is not designated as always on.